"Anything that touches memory gets the memory header" reads a comment in a moving company's quoting service, which runs on the Claude API and sets its beta headers explicitly. The rule goes wrong in one place: the request that starts a quote session with the agent's saved notes connected.

In Claude Managed Agents, those notes are a memory store (beta), and connecting one happens in the `resources` array when the session is created. An entry looks like this:

```python
{
    "type": "memory_store",
    "memory_store_id": store.id,
}
```

Attaching a store is a session endpoint call, so it takes `managed-agents-2026-04-01` like other session endpoints. Memory store endpoints, such as creating a store or a memory, take `agent-memory-2026-07-22`, and sending both headers on them returns a `400`. Amazon Bedrock differs: its memory store requests use `managed-agents-2026-04-01` as well.